# How to open Claude Code and Cowork to members under the HIPAA configuration

These steps are for an Owner of a Claude Enterprise organization that has applied the HIPAA configuration, the setting that places local Claude Code and Cowork sessions under its Business Associate Agreement (BAA) with Anthropic.

**1. Sort features by availability.** A feature that is "Available" needs no Owner action, although one that sits inside Cowork or the Code tab becomes available only after an Owner turns on Cowork or the Code tab. A feature that is "Off until an Owner turns it on" is off by default and is enabled in Organization settings. For a feature that is "Not available", no setting turns it on.

**2. Turn on the Code tab.** Go to Organization settings > Claude Code and turn on Desktop. Claude Code in the Code tab of Claude Desktop stays off until then, and the BAA covers it.

**3. Turn on Cowork.** Go to Organization settings > Cowork. Cowork in Claude Desktop is also off until an Owner enables it, and it is covered.

**4. Explain the terminal conditions.** Claude Code in the terminal is available to members whose seat includes Claude Code. Coverage requires that they sign in with their Claude Enterprise account and that Claude Code connect directly to Anthropic, with no cloud provider or gateway in between.

**5. Warn members about uncovered features.** Some features outside the BAA work with no action from you, among them the VS Code and JetBrains extensions and local MCP servers. Tell members to keep protected health information (PHI) out of every feature that is both Available and Not covered.